**Which Claude Desktop version does Auto mode need after February 16, 2027?**

*We update our Claude Desktop on 3P fleet slowly, and some laptops lag well behind. We also put Claude Code on a few SSH hosts ourselves. Can the stragglers wait, and does the order matter?*

They shouldn't wait. Once Claude Code's built-in safety check ends on February 16, 2027, at 10 AM Pacific Time (18:00 UTC), turns in Auto mode can fail on Claude Desktop versions below 19.9903.1. Bring every device to 19.9903.1 or later before then.

Order matters in your case. Because you install Claude Code on the SSH hosts yourself, update those hosts first and the devices afterward. Updating is one of two preparations; you also need to confirm that your model provider reviews Auto mode actions for each selectable model.